**`group.workspace_id` in Get Token Usage By Dimension**

`group.workspace_id` gives the tagged ID of the workspace where a row's usage occurred, such as `wrkspc_01AbCdEfGhJkLmNpQrStUvWx`, in responses from the Claude API's beta endpoint `GET /v1/organizations/analytics/usage`. It is populated only when `workspace_id` is in `group_by[]`. A Claude Platform organization's default workspace gets an ID like any other. A Claude Enterprise organization's default workspace, which is its only workspace, reads null. The endpoint is unavailable to organizations with HIPAA readiness enabled.

```bash
curl -G https://api.anthropic.com/v1/organizations/analytics/usage \
    -H 'anthropic-version: 2026-10-21' \
    -H 'anthropic-beta: analytics-usage-cost-2026-08-24' \
    -H "Authorization: Bearer $ANTHROPIC_API_KEY" \
    -d 'starting_at=2026-09-01T00:00:00Z' \
    -d 'group_by[]=workspace_id'
```